**When the advisor overlooks a rule written about it**

A system prompt might say "the advisor gives brief answers" and still produce long advice. The likely cause is the grammatical person of the sentence. System prompts and user messages both reach the consulted model as quoted context about what the executor, the model doing the task, is working on, so a third-person description is followed less reliably. Rewriting the rule to address the advisor directly makes compliance much more reliable. This behavior belongs to the advisor tool, type `advisor_20260301`, a beta feature of the Claude Messages API.